`claude-opus-5-6` is the ID to replace when moving Messages API code from Claude Opus 5.6 to Claude Fable 5.2:

```python
model = "claude-opus-5-6"  # Before
model = "claude-fable-5-2"  # After
```

Most steps match the migration from Claude Opus 5.5, because the two Opus models have identical prices, rate limits and default effort. Code that passes the prefix check (the check for edits to `system`, `tools` or earlier messages) on Claude Opus 5.6 needs no retest. Any `claude-opus-5-5` fallback has to be swapped for one of Claude Fable 5.2's permitted fallback targets.